**Copying cited text into a user turn breaks on Claude API `2026-10-21`**

A `text` block carrying citation entries is fine when it goes back to Claude in an `assistant` message, as one of Claude's earlier replies. The same block sent in a `user` message, or within a `search_result` block in that message, triggers a 400 error in API version `2026-10-21`. What the API rejects there is the non-empty `citations` array, so strip that field from those blocks. Turning citations on for a document or search result with `"citations": {"enabled": true}` continues to work.